"Record does not exist" looks like an error message, but when it comes back from a list call to the Infor M3 ERP it means that the list holds nothing. The data pull did not fail, so the outcome belongs in the report as empty. That reading is laid down for Claude in `data-consolidate`, the skill in Anthropic's Claude for Manufacturing plugin that consolidates ERP, maintenance and exported plant data into one dataset.